1080p is the resolution that the Zoom plugin's raw-data screen-share example requests from the Zoom Video SDK, with the stated aim of getting a high-quality screen share. The app names it with the constant `ZoomVideoSDKResolution_1080P` and supplies it together with the delegate object that will receive frames. Whether the request worked is decided by testing the returned `ZoomVideoSDKErrors` code against `ZoomVideoSDKErrors_Success`. All of this goes through the `subscribe` method of the share's raw data pipe:

```cpp
ZoomVideoSDKErrors ret = sharePipe->subscribe(ZoomVideoSDKResolution_1080P, delegate);
```